**Making an edited setting apply in Claude Desktop on 3P**

To have a changed setting take hold on a device, quit the app completely and then reopen it. The reason is timing: Claude Desktop on third-party (3P) puts device configuration into effect when it starts. An administrator who has just edited a macOS profile, a registry policy, or the Linux file `/etc/claude-desktop/managed-settings.json` should therefore include a full quit and relaunch after each change.